Blocking a skill in Claude Code reached further after release 2.1.283 on September 25, 2026. For a skill that Claude Desktop delivers as a plugin, the block was extended to cover that delivery as well, through the deny rule written `Skill(anthropic-skills:<name>)`. For a skill known by an alias or a display name, matching on those names was added to deny rules of the form `Skill(skill:<name>)`.